**Q: So I hooked an MCP server up to my Claude Managed Agents agent, and now I'm staring at the response wondering how its tools are represented. What should I look for?**

Search the agent object's `tools` array for an entry with `type: "mcp_toolset"`. It contains a `mcp_server_name` string and a `configs` array of per-tool entries. Each of those entries has a `name` string, a boolean `enabled` and a `permission_policy`.

The toolset also has `default_config`, the resolved default configuration for all tools from that MCP server. The server's `url` isn't part of the toolset entry; it appears in the agent's separate `mcp_servers` array, whose items have `type: "url"`, `name` and `url`. All of this comes back from Create Agent (`POST /v1/agents`), a beta endpoint that needs `managed-agents-2026-04-01` in the `anthropic-beta` header.